# The Arfiti Plugin for Claude: What It Contains

Arfiti is a plugin in the Claude marketplace, listed at claude.com/marketplace/plugins/arfiti. Its purpose is to put the Arfiti finance system inside Claude. According to the listing, the package holds the Arfiti connector, an operating guide to the connector's tools and the procedures that Arfiti's own agents follow. It also covers financial reports, budgets, cost allocation, migration from another system and country setup.

## The connector

The plugin ships one connector, which is itself called Arfiti. Its endpoint is mcp.arfiti.com.

## The general operating skill

Among the plugin's skills, `arfiti-erp` has the widest described scope. It operates the Arfiti ERP (enterprise resource planning system) through its MCP (Model Context Protocol) connector. With it, transactions are posted, and the following areas are managed:

- customers, vendors and employees;
- banking, payroll and expenses;
- fixed assets, budgets and projects;
- tax and period close.

## The three agents

One agent analyzes documents, and two research a country's rules.

The `balance-sheet-analyzer` takes a balance sheet or trial balance document, pulls out structured account lines, maps them to the entity's chart of accounts (its list of ledger accounts) and detects what additional data is needed.

The `payroll-specialist` consults official sources on a country's payroll taxes and contributions, including brackets and ceilings. It also researches which authorities an employer pays and the statutory per-diem and mileage limits.

The `tax-researcher` likewise works from official sources. Its subjects are a country's indirect taxes (VAT/GST/sales tax), tax authorities and jurisdictions, filing forms and calendars, and withholding tax on payments.